Owners of jammed 3D printers get help from a troubleshooting agent, and the developer wants its searches aimed at one manufacturer's support site, `support.example.com`. She had been adding the site's name to every prompt and hoping the results came from there.

Claude Managed Agents (beta) has settings for this, and under `limited` networking the site belongs in two places. The first is `allowed_hosts` in the cloud environment's `networking` value, because in that mode the host list also applies to the `web_search` and `web_fetch` tools:

```json
{
  "type": "limited",
  "allowed_hosts": ["support.example.com"]
}
```

The second is the `allowed_domains` setting of the `web_search` tool. Naming the site there as well makes the tool search it. The first entry is not private to the search tool: once `support.example.com` is in `allowed_hosts`, the sandbox itself can send requests to that host.